# Questions and Answers: IDC, HCLTech and Claude Marketplace Customers

These questions cover three articles that appeared on Anthropic's Claude enterprise announcements page in September and October 2026.

**What did IDC do with Claude?**
According to an article dated Oct 28, 2026, IDC took two steps. It integrated Claude as part of Quanta, its platform, and it rolled Claude out across its own business. The article's title is "IDC brings Quanta into Claude and adopts Claude across the company".

**At what level did HCLTech join the Claude Partner Network?**
HCLTech joined as a Global Premier partner, as reported in an article dated Oct 21, 2026.

**Which of HCLTech's customers were named as the audience?**
The October article said that HCLTech would bring Claude into the solutions it provides for banks, hospitals, telecom companies and manufacturers. That was stated as a plan for the future.

**Which company expanded its Vercel plan through Claude Marketplace?**
CodeRabbit did, according to an article dated Sep 23, 2026.

**Who expanded Snowflake capacity, and how?**
Power Digital and ThoughtSpot did. The September article reported that the two companies used their existing Anthropic commitment to expand their Snowflake capacity.

**In what order were the three articles published?**
The article on CodeRabbit, Power Digital and ThoughtSpot came first, on Sep 23, 2026. HCLTech's followed on Oct 21, 2026, and IDC's appeared a week after that, on Oct 28, 2026.